Developers who want to use Anthropic's Python library from its source code can have `pip` install it directly through git. One command does this:

```sh
$ pip install git+ssh://git@github.com/anthropics/anthropic-sdk-python.git
```

The package installed this way is the Anthropic SDK for Python, which provides access to the Claude API from Python applications. Installing via git is one of the ways that its contributor guide, CONTRIBUTING.md, lists for using the repository from source.